**Telling background events from cross-session messages in the TypeScript Agent SDK**

Two similarly named tools lead to different message origins in Claude Code. Cloud sessions use the server-side `send_message` tool, whose deliveries are task notifications. The cross-session `SendMessage` tool produces no task notification, so an application looking for its messages should check for `kind: "peer"` on `origin` and read the peer origin fields. A background event, for example a task that has finished, falls on the other side: in the TypeScript Agent SDK its `origin` has `kind: "task-notification"` and leaves `subkind` unset.